**Q: Do I need to stand up my own cron box to have an agent do the same job every morning? We're evaluating self-hosted Claude Managed Agents.**

Usually not. Self-hosted Claude Managed Agents includes scheduled deployments, which run an agent at set times so that repeating work, such as a nightly report, happens with nobody starting it and no scheduler for you to maintain. Your own server starts a new session for every run.

One exception matters: if your own authorization service replaces the built-in roles, scheduled deployments aren't available, and a scheduler such as cron has to start each session.

Since you're still evaluating, note that access to the self-hosted product is requested through your Anthropic account team.